**Q: I assumed the Contract Reasoning skill in Claude for Healthcare would keep stopping to check in with me while it works through my contracts. Is that how it goes?**

No, it pauses only once. After you ask your question, Contract Reasoning, a skill in Anthropic's experimental Claude for Healthcare plugin, turns the question into a research brief and shows you a plan. The plan sets out how it read your question and what it will read, and the skill waits there for your go.

Once you confirm, the reading happens silently. The reply arrives in chat in two parts: the judgment calls come first, and then the answer itself, with a quote behind every claim.